**Configuring an MCP server's tools for a Managed Agents agent in Terraform**

Setting up the tools of an MCP server that an agent connects to involves three decisions: which server is meant, how its tools are configured by default, and which individual tools differ from that default. The Anthropic Terraform provider, a public beta, maps these to `mcp_server_name`, `default_config` and the `configs` list. None of the three is marked as required. Together they make up a `tools.mcp_toolset` entry on the `anthropic_beta_agent` resource.

```terraform
tools = [{
  mcp_toolset = {
    mcp_server_name = "my_server"
    default_config  = { permission_policy = { always_ask = {} } }
    configs         = [{ name = "my_tool", permission_policy = { always_allow = {} } }]
  }
}]
```